**Working on the AGENTS.md plugin from source**

A developer who loads Claude Code's `AGENTS.md` plugin from its folder with `claude --plugin-dir mods/agents-md` must key its settings differently from the built-in's `"agents-md@builtin"`:

```json
{
  "pluginConfigs": {
    "agents-md": {
      "options": { "instructionFiles": "claude-md-and-agents-md" }
    }
  }
}
```

The tests in `tests/` are run with `claude plugin test <this folder>`, and the module itself is found at `hooks/register.ts`. All of this lives in the agents-md mod's folder in the anthropics/claude-code repository.